**A response cut off at its length limit**

Picture a 20,000-word guide that Claude is writing when the response hits its length limit mid-sentence. Asking again would produce a new guide, while the developer wants the remainder of this one. On the Claude API, the paused response can come with a resumption token, and a follow-up request that carries the token lets Claude pick up the same turn. This ability to stretch one assistant turn over multiple requests is the beta feature called Resumable Messages.